The Zoom plugin is a partner-built Claude plugin, kept under `partner-built/zoom-plugin` in the GitHub repository anthropics/knowledge-work-plugins. It is meant for planning, building and debugging Zoom integrations. Among its skills is one named rest-api, whose examples folder holds `meeting-lifecycle.md`, titled "Meeting Lifecycle - Complete CRUD with Webhook Integration". That file gives working curl and Node.js examples that follow a meeting through Create → Update → Start → End → Delete, together with webhook event integration.